**Our latest plugin release is broken. Can I roll members back through the Claude API, then go back to automatically serving new uploads once it's fixed?**

You can roll back, but you currently can't return to automatic serving afterward. Update Plugin changes which stored version of an organization-owned Plugin is served to members, and going back to an earlier version is one use for it:

```
POST /v1/organizations/plugins/{plugin_id}
```

Making this call pins the served version. Versions uploaded through the API after that are still stored, but they no longer change what members get. Pinning cannot currently be undone, whether through the API or in claude.ai. Your fixed release would be stored on upload without becoming the served version on its own.